# A note to a colleague moving a multiagent design to Amazon Bedrock

You asked whether the agent we built with Claude Managed Agents on the Claude API will run unchanged on Amazon Bedrock. It won't, and the reason is its `multiagent` block, the part of the agent that says how it hands work to other agents.

Bedrock offers multiagent orchestration in beta for all models, but the block there takes one type only: `coordinator`. Our agent uses `multiagent_20261001`, which Bedrock doesn't have. Advisor models, which the primary thread consults for guidance, are missing there too.

Here is what that costs us. A `coordinator` agent delegates to subagents that you list in advance. It can't start workflow runs (programs the agent writes to run many agents in the background), and it can't define subagents itself. Both abilities belong to `multiagent_20261001`. The `coordinator` type does support an advisor in general, so don't be misled by that: on Bedrock there is no advisor model to pair it with. What remains for a Bedrock version is delegation to a fixed list of agents.

If we need workflow runs or the advisor, the choices are the Claude API, Claude Platform on AWS, or Claude Models on Google Cloud (Anthropic managed). The feature is in beta on every model on those as well, and it requires the `managed-agents-2026-04-01` beta header.

On data handling, multiagent orchestration is not eligible for zero data retention, apart from self-hosted Managed Agents under Legacy ZDR, and no Managed Agents sub-feature is eligible for HIPAA. Sessions are stateful resources, so a transcript stays until someone deletes it. Those terms cover `/v1/agents`, `/v1/sessions` and `/v1/environments`.